**`sessionStatusLine` (Claude Desktop, third-party deployments)**

`sessionStatusLine` shows one line of text above the message box in Cowork, Chat and Code. The text is whatever a program run by the app prints. Claude Desktop v4.4212.0 (2026-10-29) added it as a third-party (3P) setting, with rules about the program's location and permissions. On macOS and Linux, the program and every folder above it must be writable only by root. On Windows, it must be in Program Files on the system drive.